An hourly Claude usage series can skip from 02:00 to 05:00 with nothing between, because the beta Usage and Cost Analytics API returns no row for an empty bucket. Sequence needs attention as well. Rows are ranked largest first, and even a time series begins with the most recent bucket. For chronological output, set a bucket width, add `order=asc`, and rank with `order_by=time`:

```
GET /v1/organizations/analytics/usage?starting_at=...&ending_at=...&time_bucket_width=1h&order_by=time&order=asc
```